At a commercial greenhouse, Claude can request that roof vents be opened. The grower has two rules for the software: the vents open only when the wind sensor reads below a set level, and each request is written to the farm's own log in its own format. The developer wonders whether an automatic loop suits this.

It does not. The tool runner, a beta feature of Anthropic's SDKs, runs tools automatically when Claude calls them and manages the request/response cycle and conversation state. Three needs call for the manual tool-use loop instead: human-in-the-loop approval, custom logging, and conditional execution of tools. The greenhouse has two of them, since the wind check is conditional execution and the farm log is custom logging. The developer therefore writes the manual loop, handling tool calls, tool results, and conversation management in application code.